**A routing file with one column missing**

Suppose a spreadsheet lists parts, operation sequences, and setup and run standards but has no work center column. It looks like a routing, yet it misses part of the signature, so it is treated as unrecognized and named, with nothing filled in to make it load. The same test applies to operation actuals, which need a production work order, an operation, and the hours booked. These header signatures are listed in `reference/join-keys.md`, and the rule comes from data-consolidate, a skill in the Claude for Manufacturing plugin.